**`claude plugin validate` on a marketplace directory**

When its argument is a Claude Code marketplace directory, `claude plugin validate` examines the catalog file `.claude-plugin/marketplace.json` inside it. The check covers three things: the JSON syntax, the required fields, and each plugin entry in the `plugins` array.

```bash
claude plugin validate ./my-marketplace
```

For a valid file, the output ends with `✔ Validation passed`. One gap remains: an entry whose `source` points to a directory that doesn't exist still passes, and the failure only appears at `claude plugin install`.